The Zoom plugin's Android Join/Start Pattern includes a guardrail on the format of meeting identifiers: "Normalize meeting identifiers as strings of digits." The attendee join flow in that Meeting SDK example reflects it, since the app executes the join with a normalized meeting number plus passcode. This partner-built plugin is part of Anthropic's knowledge-work-plugins repository on GitHub.